The design-playground template, from the playground skill in the Playground plugin (GitHub repository anthropics/claude-plugins-official), gives Claude an instruction about backgrounds for the live preview in a playground, the interactive HTML page where a user adjusts design controls. Claude is to show the preview on both light and dark backgrounds if that is relevant, and to include a context toggle.